Knowing where a file sits in the Anthropic Rust SDK is not enough to decide whether one of its lines belongs to the generator or to a person. Hand-written imports, methods and entire blocks are found inside many generated files, and no comment marks a file as generated. Most of the code comes from the OpenAPI spec. This explanation appears under "Rules every generated repository shares" in the CLAUDE.md of anthropics/anthropic-sdk-rust, language-independent text that the file says the other languages' SDKs for this API also carry.